**Is there starter code for a Claude Tag gateway, and can I put it straight on the internet?**

Anthropic publishes a sample at https://github.com/anthropics/claude-tag-wif-gateway-sample, written in Python under the Apache 2.0 license. Don't expose it directly: it listens on plain HTTP, so terminate TLS in front of it.

Make two edits in its `config.yaml`. Set `audience` to the public address you register, such as `https://gateway.example.com`. Then add a `principals` entry for the **Control subject**, the reserved test identity used by the console's connection check, with this setting so that it maps to no service:

```yaml
allowed_services: []
```

Copy the control subject from the **Connect a gateway** dialog, since the example config has a placeholder organization ID.